Every rate-limit entry for a Claude API workspace points in two directions: to the workspace it concerns and to the organization's RateLimit entry it applies to. In responses from the beta List Workspace Rate Limits endpoint, the workspace is identified by the string field `workspace_id`. The link to the organization side is the `id` of that RateLimit entry, which the workspace entry stores in `rate_limit_id`.